An interactive inline visual from Claude can serve as a practice tool inside the chat, with the explanation right beside it. A student can ask for a simulation with inputs to change, a quiz that shows where their understanding is off, or a problem that responds while they work it. Inline visuals are the diagrams, charts and tools Claude builds within an answer. They work on claude.ai web and in the desktop apps, on all plans while in beta, and not yet on mobile.